An older Claude SDK release may not recognize `"type": "multiagent_20261001"` or the `workflow_run.*` events used by dynamic workflows in Claude Managed Agents (beta). It is tempting to force the code through with a cast or by switching off the type checker for those lines, but neither workaround should be used. Two routes are acceptable, in order. First, move to the SDK release that has the types, which for Python means 1.13.0 or newer. If that isn't an option, record that an upgrade is pending and build the request through cURL or the `ant` CLI.